**Annotated report excerpt: a preserved-thinking migration for a coding assistant**

The excerpt below uses made-up figures for a harness calling Claude Fable 5.1 through the Claude API. That model has preserved thinking: a `thinking` block stays valid only while the `system` prompt, `tools` and messages before it are unchanged.

> **Baseline.** Conversations with a break: 40%. First-break turn: median 6, range 3-14. Thinking replayed on most turns of the slice.
> **Causes, ranked by reasoning lost.** (1) System prompt re-rendered between requests: fixed. (2) Background compaction: measured and decided.

*Note on the baseline.* It has three parts: the share of conversations that break, how first-break turns are distributed, and how much of the slice replayed thinking. Causes are ordered by the turns of reasoning each one loses.

*Note on cause 2.* This product does not use the `compact-2026-09-04` beta, so its background compaction has no natural append-only form. The deliverable is therefore a decision: measure the cost, select a production value for `prefix_mismatch_behavior`, set it explicitly, and log `input_transformations` or the 400 errors under either value.

> **Production setting.** `"drop_block"`, approved and applied as the final diff.

*Note on the value.* `"drop_block"` keeps serving and gives up the reasoning after the edit point, which makes it a stopgap. `"error"` rejects the request loudly and suits a harness in which any mismatch signals a bug; with cause 2 still unfixed, it was ruled out here.

*Note on timing.* The setting shipped on its own, after the code fixes. It was applied only when the replayed slice showed zero new drops for cause 1, the one cause that had been fixed.